**Q: Task Manager for GoHighLevel: which connector does it ship with, and what does it connect to?**

The connector is named Makebox Ghl, and it connects to `mcp.makebox.ai`. It is part of Task Manager for GoHighLevel, a plugin in the Claude marketplace for running GoHighLevel tasks from the chat. The plugin's listing names Makebox Ghl first among the included items, ahead of the plugin's seven skills, and the listing describes the plugin as giving access to all MakeBox tools for GoHighLevel.